**Q: What should the WACC vs. terminal growth table look like in an initiating-coverage valuation?**

The Task 3 workflow of the initiating-coverage skill, in Anthropic's financial-services repository, tells Claude to format this sensitivity table as a heatmap that runs from green for high values through yellow to red for low values. The cells hold price per share, with WACC (weighted average cost of capital) down the rows and terminal growth rate across the columns. In the workflow's illustrative table, the price rises as WACC falls and as terminal growth rises. The highest value, $68, sits at a 9.0% WACC and 3.5% growth, while the lowest, $36, sits at a 12.0% WACC and 1.5% growth.